Agent, environment, session, stream: these four steps, in this order, form the minimal end-to-end code path of Claude Managed Agents. Two of the four have lifecycles of their own. An agent supports create, update, list-versions and archive. A session passes through status transitions, among them idle and terminated, each with its own semantics, and there are rules for resuming.